**Q: I swapped our model over to Claude Opus 4.6 and assumed everything from our older setup carries over, including prefilled assistant turns and a fixed thinking budget. Safe assumption?**

No, both of those habits are affected. Claude Opus 4.6 launched on February 5, 2026 as Anthropic's most intelligent model for complex agentic tasks and long-horizon work, and the launch brought two API changes.

Prefilling, meaning supplying the start of the assistant's message yourself, is not supported on Opus 4.6, so those partial assistant messages have to come out of your requests. Manual thinking, the configuration that pairs `type: "enabled"` with `budget_tokens`, was deprecated for the model. Anthropic's recommended thinking setting for Opus 4.6 at launch was adaptive thinking, `thinking: {type: "adaptive"}`.